An IT administrator at a university has several departments in separate workspaces and is asked which department used which Claude model, and on what service tier. Her workaround is a stack of separate queries merged in a spreadsheet.

Anthropic's Admin API can produce the whole breakdown in one query. The `usage_report/messages` endpoint accepts the array parameter `group_by[]` with several dimensions at once, and every result then carries a field for each dimension. In Python, with `response` as the parsed JSON from a request made with an Admin API key (`sk-ant-admin...`):

```python
params = {
    "starting_at": "2025-06-01T00:00:00Z",
    "ending_at": "2025-06-08T00:00:00Z",
    "group_by[]": ["model", "service_tier", "workspace_id"],
    "bucket_width": "1d",
}

for bucket in response.get("data", []):
    for result in bucket["results"]:
        print(result.get("model", ""),
              result.get("service_tier", ""),
              result.get("workspace_id", ""),
              result.get("output_tokens", 0))
```

Each printed line identifies its model, tier and workspace, which lets her attribute the tokens to a department.